**Design note: why the effort comparison uses repeated runs**

*Context.* An eval harness is being set up to decide how far the effort setting of a Claude-powered app can be lowered while quality stays equal or better. Two designs were considered. Design A runs the eval once per effort level and compares results case by case. Design B runs each level several times and compares aggregate results.

*Decision.* Design B is adopted.

*Reasoning.* Design A assumes that lower effort breaks particular cases and that those cases can be listed and inspected. Failures at lowered effort do not behave that way. They shift from one run to another, since shallower thinking gives out wherever a case's margin is thin. A single-run comparison therefore shows which thin-margin cases happened to fail that time, and the next run may show a different set.

The test that supports an effort cut is aggregate non-inferiority: across multiple eval runs, the lower setting's overall result is no worse than the current one. Per-case reads are never the basis for the decision, whether they seem to favor the cut or to argue against it.

*Stopping condition.* The harness does not step effort down indefinitely. Each additional reduction saves less than the previous one while variance grows, so the savings level off in steps. The descent stops inside the noise band, the spread that repeated runs of an unchanged configuration produce.

*Related check.* Prompt cache health is re-verified after every effort decision, including a check that `cache_read_input_tokens` is nonzero in responses. A lever change can silently turn a healthy cache into a cost regression that looks like model behavior.